Half-day sales workshops have a coffee break in the middle, and the trainer, Dmitri, doesn't want fifteen minutes of empty chairs in the saved video. He asks the developer of his company's training portal, built on the Zoom Video SDK for Web, for a way to hold the capture and pick it up again after the break.

The SDK offers a pair of calls for this on the recording client, the object returned by `client.getRecordingClient()` after joining a session. As the cloud recording guide in the Zoom plugin of Anthropic's knowledge-work-plugins repository shows, `pauseCloudRecording()` pauses a cloud recording and `resumeCloudRecording()` resumes it. Both are awaited:

```javascript
// Pause
await recordingClient.pauseCloudRecording();

// Resume
await recordingClient.resumeCloudRecording();
```

The developer gives Dmitri two buttons, one that runs the pause call when the break begins and one that runs the resume call when people return.